A support engineer for a remote-interview app receives an odd report: after a candidate leaves a call and comes back, every notification appears twice. The team is also planning a deployment update next week.

The cleanup step of the Zoom plugin's Video SDK Flutter preflight runbook, in the GitHub repository anthropics/knowledge-work-plugins, covers both concerns. In a Zoom Video SDK Flutter app, it says to leave or end the session and release helper and client resources. It also says to remove listeners, the registered handlers for SDK events, in order to avoid duplicate callbacks on rejoin. Doubled notifications after a rejoin match the symptom that this rule is meant to prevent, so the engineer can ask developers to check the leave path.

For the coming deployment, the runbook says to re-check SDK version compatibility before deployment updates.